Anthropic doesn't have a complete host list for one optional feature of Claude Desktop on third-party (3P), because outside sites decide where they serve their video from. Four entry points are known: `drive.google.com`, `www.loom.com`, `player.vimeo.com`, and `www.youtube-nocookie.com`. A firewall team allows these four along with each site's video-serving hosts. The feature is playing videos on slides, which applies to version 20.3155.0 or later with `artifactsEnabled` set to `true`.